**Which paths should I grep for to catch the retired prompt tools APIs?**

*I inherited a repo that uses the Claude API and was told "the experimental prompt stuff is gone."*

Search for these three endpoints:

```
/v1/experimental/generate_prompt
/v1/experimental/improve_prompt
/v1/experimental/templatize_prompt
```

They were the experimental prompt tools APIs, which generated prompts, improved prompts, and turned prompts into templates, in that order. A July 17, 2026 announcement said they were being retired on August 17, 2026, together with the legacy Workbench in the Claude Console. After removal, requests to any of them return an error. The `templatize_prompt` path was included in the retirement just like the other two, so every match in the repo is a call that needs removing.